Site reliability engineer Omar has been asked for a failure rate on the Claude Code cloud sessions his company hosts. His draft treats every session that did not finish cleanly as a failure, including those the infrastructure shut down.

In a Claude Code self-hosted environment (public beta, Team and Enterprise plans), the runner process that executes sessions reports endings in three Prometheus counters, each labeled by `client_platform`, the session's origin:

- `claude_code_self_hosted_runner_sessions_completed_total` counts sessions that ended cleanly. What qualifies is broader than a plain clean exit.
- `claude_code_self_hosted_runner_sessions_failed_total` counts sessions that ended in failure.
- `claude_code_self_hosted_runner_sessions_interrupted_total` counts sessions the runner terminated for an operational reason rather than a session outcome.

Omar bases his report on the failed counter and charts interruptions separately. He avoids reading the completed counter as a count of clean process exits alone.